**Q: I've set up plenty of catalogs that link out to files elsewhere, so I put `marketplace.json` on one HTTPS host and the plugin archives on another. Claude Desktop loads the marketplace, yet those plugins aren't listed. Isn't a link a link?**

For a plugin marketplace in Claude Desktop on 3P, the location of the archive matters. When a plugin's archive is on a different origin from `marketplace.json`, the plugin goes missing from the **Plugins** page.

Serve each archive from the same origin as `marketplace.json`, which in your setup means moving the archives to the host that serves the catalog file. While you're editing the catalog, check `main.log` too: if it says `archive has no sha256`, add that archive's digest to `marketplace.json`.